A logistics director at a mid-sized distributor has been told by two agencies that a new internal ordering system will take most of a year. She wants to know whether any firm works on a shorter schedule and how it could.

One example appears in Anthropic's Claude Platform customer case study on Headstart. Headstart is an AI-native software development company, a firm whose development work is built around AI tools, and it uses Claude to deliver enterprise software projects in weeks instead of months. The case study says Headstart does this while maintaining high security standards. The method it describes is a division of labor: Claude generates nearly all of the code that a client's project requires, and co-founder Nicole Hedley spends her own time on architecture design and problem solving.